**Claude Approvals and Claude's own approval after a push**

Claude Approvals, which decides from `.claude/approvals.yml` who has to approve a pull request and when Claude may approve it, treats Claude's approval as tied to the evaluated commit. When it evaluates a new push, it normally asks GitHub to dismiss the approval that Claude gave earlier. Claude then approves the new commit only if the **Claude Approvals** check passes again.